Minor versions of the Anthropic Java SDK can contain certain backward-incompatible changes, even though the package generally follows SemVer (semantic versioning) conventions. Two kinds qualify. One is a change to library internals that are technically public but not intended or documented for external use. The other is a change that isn't expected to impact the vast majority of users in practice.